While reviewing a pull request, Hana notices that her teammate's Terraform block lists memories from a store but never opts in to the memory beta. She wonders whether the request will be missing a header value and whether it has to be added by hand.

Nothing has to be added. The `anthropic_beta_memories` data source of the Anthropic Terraform provider (public beta) always sends `agent-memory-2026-07-22` in the `anthropic-beta` header.

The data source does have an optional `betas` argument, a list of strings, but it is for further values. Whatever it holds is sent in addition to `agent-memory-2026-07-22` and in addition to the `betas` set on the provider itself. The header can therefore carry values from three places: the fixed memory value, the provider's `betas`, and the data source's `betas`. Hana can approve the block without the argument.